# Tenant usage keys: questions from a new tenant administrator

**Who needs a tenant usage key in Claude for Government?**
This beta feature serves tenant administrators and teams that pull usage and estimated cost for several organizations into their own tools through the Analytics API. Someone who wants one organization's figures, or a breakdown by member or by hour, uses an organization's key with the Analytics API instead.

**What has to be on first?**
The **Tenant usage keys** setting. It is in the tenant admin portal at **Settings > Config**, under **Admin Console**. Expand it, turn on the switch, and click **Save changes**.

**What if that setting isn't there?**
Contact your Anthropic representative.

**Where is the key made?**
At **Settings > Admin API keys** in the same portal. Choose **Usage and cost reports** under **This key can read**, give the key a name, and click **Create key**.

**Can the key be viewed again later?**
Not in full. It appears once, so copy it and store it safely before you click **Done**.

**Can an organization keep itself out of these reports?**
Yes, as long as the tenant hasn't locked **Tenant usage keys** on. The organization is excluded if **Tenant usage keys** is saved as off on its own **Config** page. It is also excluded if **Analytics API** is saved as off there, provided the tenant hasn't locked that setting on and the organization hasn't saved **Tenant usage keys** as on.

**An organization shows Analytics API as off but never saved that choice. Is it excluded?**
No. When **Analytics API** is off only by default or from the tenant, that setting doesn't exclude the organization.